# Worked example: sorting findings with the performance-optimization command

Suppose a hypothetical web application has two flaws. Its server reads files synchronously, and its search page runs an expensive operation on every keystroke. Anthropic's November 25, 2025 guide to CLAUDE.md files offers an example Claude Code slash command, `performance-optimization.md`, which is a saved review prompt whose checklists cover both.

**First flaw.** Synchronous file operations appear in the command's async and concurrency checklist. The same list has four other items: blocking I/O operations that should be async, sequential operations that could run in parallel, missing `Promise.all()` or concurrent execution patterns, and unoptimized worker thread usage.

**Second flaw.** The search page matches "No debouncing/throttling on expensive operations" in the frontend performance checklist. Its five neighbors there are render-blocking JavaScript or CSS, missing code splitting or lazy loading, unoptimized images or assets, excessive DOM manipulations or reflows, and missing virtualization for long lists.

**The report.** The command asks for each flaw to be written up in this format:

```markdown
For each issue identified:
1. **Issue**: Describe the performance problem
2. **Location**: Specify file/function/line numbers
3. **Impact**: Rate severity (Critical/High/Medium/Low) and explain expected performance degradation
4. **Current Complexity**: Include time/space complexity where applicable
5. **Recommendation**: Provide specific optimization strategy
6. **Code Example**: Show optimized version when possible
7. **Expected Improvement**: Quantify performance gains if measurable
```

Three of the seven parts are conditional: complexity applies "where applicable," the code example "when possible," and the improvement figure "if measurable."

**After the fixes.** If a later run finds the code well optimized, a different instruction applies. The command then calls for confirming the optimization status, listing the performance best practices that are properly implemented, and noting any minor improvements that remain possible.